**Saying what is about to run in a single sentence**

A developer agreeing to a full eval of a Claude app needs four details: how many cases, how many repetitions of each, which model, and roughly how long. The duration must be measured, by taking the elapsed time of a pilot of M cases and scaling it by N/M. All four fit into the short summary "N cases × R reps on `<model>`, ~Z minutes". If the developer asks about cost or sets a budget, a real estimate from the pilot's `usage` replaces that summary.